Claude Code has several routes for sending work to the background: the `run_in_background` parameter on the Bash, PowerShell, and subagent tools, the Ctrl+B shortcut, background runs of forked skills, and the automatic move of subagents, long MCP tool calls, and timed-out shell commands. One environment variable closes all of these routes, `CLAUDE_CODE_DISABLE_BACKGROUND_TASKS=1`. It leaves MCP tasks and the Monitor tool running in the background. Disabling background sessions too takes a second variable, as in this pair:

```bash
export CLAUDE_CODE_DISABLE_BACKGROUND_TASKS=1
export CLAUDE_CODE_DISABLE_AGENT_VIEW=1
claude
```